**Q: A card sale doesn't land in my account the day it happens. How does Anthropic's cash flow skill account for that with Stripe, Square or PayPal?**

It measures the delay from your history. From PayPal, Stripe and Square, the cash-flow-snapshot skill in the Small Business plugin pulls settlement history, which consists of the transaction date, the amount and the settlement date. The gap from transaction date to payout date is the settlement lag. The skill uses that lag to compute, for each payment source, the average payment delay and the variance of that delay.